**Will a workspace spend limit keep one team within budget?**

*Here's my plan for Claude Models on Google Cloud (Anthropic managed): several teams share one Google Cloud project, each gets a workspace, and each workspace gets a spend limit. That caps every team, right?*

Workspace limits alone won't do it. IAM roles granted on the project let a team use every workspace in that project, so a team that reaches the limit on its own workspace still has access to the others.

To restrict one team's spend, give that team its own Google Cloud project. Account setup creates an Anthropic organization for the project, and you set the limit on that organization: open the Claude Console, go to `platform.claude.com/spending/spend-limits`, and set **Monthly spend limit**. Repeat for each team that needs its own ceiling.